**Q: I thought the mobile app could only attach to a Claude Code session I'd already opened on my computer. Can it start a new one there?**

It can. The shell command below lets you spawn a new local Claude Code session from the mobile app:

```
claude remote-control
```

It is available on the Pro, Max, Ultra, Team, and Enterprise plans, on CLI v2.1.51+, so check both your plan and your CLI version if it doesn't work.

You were probably thinking of the similarly named slash command `/remote-control`, which lets you control a local session from your phone or the web. Remote control is off by default in Claude Code and may be disabled by your organization's policy.